At a fintech startup, Yuki wants Claude Code to refuse gateway sessions from anyone who hasn't logged in to the company's organization, so that Enterprise Admin Console settings apply to them.

The managed setting `enforceAnthropicSignIn` does this: a session on a cloud provider or a gateway starts only if the developer is signed in to the organization.

```json
"enforceAnthropicSignIn": true
```

She writes `true` with no quotation marks, since a quoted value keeps Claude Code from starting. She also keeps the key away from computers that run Claude Desktop on the organization's provider. There, Claude Code refuses the sessions that Claude Desktop starts, even for a signed-in developer, which stops sessions in the Claude and Code tabs as well as scheduled tasks.